# Code review: a test-runner tool for Claude async tools (Python)

This handler was submitted for a loop that uses async tools on the Claude Messages API, where a slow call gets an immediate `tool_result` with `"status": "running"` and a final one later. `executor` is a `ThreadPoolExecutor`, `running` maps call ids to futures, and `run_tests` does the work.

```python
def first_result(name, tool_use_id, tool_input):
    if name != "run_tests":
        raise ValueError(name)
    running[tool_use_id] = executor.submit(run_tests, tool_input["package"])
    return {"type": "tool_result", "tool_use_id": tool_use_id,
            "content": "Started.", "status": "running"}
```

**Keep:** submitting the work to the executor and replying at once is the right shape for a slow tool. A quick tool added later should run inline and return a final result.

**Fix the error paths.** An unknown name raises here, and so does a missing `package`. Both should return a result with `"status": "failed"`, with text such as `"Missing input: package"` or `f"Unknown tool: {name}"`. The caller should also catch what a tool throws, because exiting the loop would lose Claude's response and any late results already collected:

```python
try:
    first_results.append(first_result(call.name, call.id, call.input))
except Exception as error:
    first_results.append({"type": "tool_result", "tool_use_id": call.id,
                          "content": f"{type(error).__name__}: {error}", "status": "failed"})
```

**Name the work.** "Started." says nothing about which package is meant. Repeat the package name in running, final, failed and stopped results, which can help Claude tell calls apart.

**Treat output as untrusted.** Label its origin and escape angle brackets, including in any error message that quotes it:

```python
return f"Output of the tests of {package}:\n" + output.replace("<", "&lt;").replace(">", "&gt;")
```

**Bound the run.** `run_tests` needs a time limit so that every call ends. It must also halt when the application signals a stop, for example through a `threading.Event`, and its child processes must halt with it.